**"Passed-only-on-retry is a fail"**

"Passed-only-on-retry is a fail" states the strict default for eval runners that re-run whole failed cases against the Claude API. Once a case has several attempts, someone must decide which attempt's grade lands in the results, and under the strict rule a case that failed first and succeeded on a later run is recorded as a fail. Whichever grade is kept, the usage of every attempt should be counted, including attempts whose grade was discarded.